# Matching exercise: five workloads, five Claude Fable 5.2 effort levels

Effort sets how much Claude Fable 5.2 thinks, how many tools it calls, how long a turn takes, and how many tokens it uses. In rising order the levels are `low`, `medium`, `high`, `xhigh`, and `max`, with `high` as the Claude API default. Pair each workload with the level it best suits.

- A. A pair-programming assistant that a developer talks to all day
- B. Thousands of quick subagent jobs, each precisely specified
- C. An attack on an open mathematical problem, with no limit on time or tokens
- D. A research agent that runs unattended for hours
- E. The hardest long-running coding job a team has, where its evals showed a benefit above `high`

**Answers**

A is `medium`, which fits interactive coding, chat, and everyday knowledge work. Turns finish noticeably sooner than at `high`.

B is `low`, suited to well-specified, high-volume work and quick exchanges. Claude Fable 5.2 tends to stop early more often at lower effort, so agentic work at `low` or `medium` should carry system prompt text about finishing the whole task.

C is `max`. Its turns are slow and use many more tokens than `xhigh`, which restricts it to rare cases like this one or to measuring the model's ceiling.

D is `high`, the fit for hard coding, research, agentic work, and long unattended runs. Compared with `medium`, it lifted scores on most coding and knowledge-work evaluations that Anthropic tracks, at the price of more tokens and time.

E is `xhigh`, justified only by the measured benefit. Anthropic's internal coding evaluations showed slight gains for many more tokens.

The order of levels is consistent across Claude models, but how much thinking a given level produces can differ by model.